A developer at a campsite-reservation site is piecing together a spreadsheet of the permissions Anthropic would get in his AWS account, guessing from role names and a colleague's memory. The exact answer is available without guesswork.

When he sets up customer-owned storage on Amazon S3 for Enterprise Frontier Safeguards (beta), which keeps a workspace's Sealed Safety Data in his own bucket, the **Create in AWS** step hands him a setup file. It is either a CloudFormation template or a Terraform file, and it contains each role's full policy, with every action and every condition.

He opens the file, reads the policies role by role, and fills in the spreadsheet from them. That review belongs before the file is run. The one value in it that he can set himself is `ReviewExpiryDays` (`review_expiry_days` in Terraform).